**Ticket says "fix dropped thinking after model routing change." Entries read `model_binding_mismatch`. What do I patch?**

Nothing in your history handling. In the Claude API's `input_transformations` array, which comes with the beta header `thinking-binding-controls-2026-08-01`, a `thinking_dropped` entry with reason `model_binding_mismatch` means that the model you're now calling can't read thinking blocks from the model that produced them. It follows from the switch and isn't a bug in your code. Keep sending the whole conversation.

`organization_binding_mismatch` belongs in the same category: another account produced the block, so the API dropped it, and that isn't yours to fix either. The reason worth a ticket is `prefix_binding_mismatch`, which says that content before a block changed after Claude produced it.